**Q: A teammate told me MCP servers can never log to stdout. Mine is in Kotlin and served over HTTP. Do I have to strip out my console logging?**

No. Your teammate's rule is real, but it covers STDIO-based servers only. For an HTTP-based Model Context Protocol (MCP) server written in Kotlin, logging to standard output is fine, because that output doesn't interfere with HTTP responses.

The ban matters when the server uses the STDIO transport. There, writing to stdout corrupts the JSON-RPC messages and breaks the server, so `println()`, which writes to stdout by default, must never be used. If you later run your Kotlin server over STDIO, move its logging to a library that writes to stderr or to files.